Reliable reasoning over an enormous codebase was the ability that decided which AI agent Salesforce would put first in its engineering work. On that ground, according to the Anthropic case study "Re-engineering how a global enterprise builds itself," Salesforce chose Claude Code and made it the primary AI agent across all of engineering.